**Memory versions from a session's writes**

A memory version is the immutable record created by each change to a memory in a Claude Managed Agents memory store (beta). When an agent writes to a `read_write` mount, the content persists back to the store, the resulting versions are attributed to that session, and other sessions sharing the store stay in sync. Self-hosted sandboxes are an exception in timing. Their store directory is a local copy that the environment worker syncs, so a change reaches the store and other sessions only at a sync.